**We use Code Review and Claude in Slack heavily, but I can't find that activity in the per-user token report. Is something broken?**

Nothing is broken. The legacy Claude Enterprise report `GET /v1/organizations/analytics/user_usage_report` includes only usage attributed to a user account. Code Review usage has no user account, and neither does Claude Tag (Claude in Slack) usage in Slack channels, so both are left out. Claude Tag one-to-one direct messages do appear, with product `claude-tag`, but only for members who have connected a Claude account.

To see all usage broken out by product, call the other report:

```
GET /v1/organizations/analytics/usage_report?group_by[]=product
```